**Q: The agent security review cookbook only handles Claude Managed Agents sessions, doesn't it? My logs come from the Agent SDK.**

It handles yours too. `CMA_agent_security_review.ipynb` in anthropics/claude-cookbooks turns Managed Agents sessions, Messages API logs or Agent SDK logs into transcripts for an after-the-fact security review of finished agent sessions.

You begin by describing what each agent may do, convert the logs, and flag what looks off with rules in code. Claude then reviews each session in a dynamic workflow, and your code checks that workflow's custom tool calls. The result is a ranked report with quoted evidence that you can act on. Parts 1 and 2 of the notebook run offline.